**Q: Where in the Anthropic Rust SDK can I read the requests to raise a spend limit?**

These are called spend limit increase requests, and the Anthropic Rust SDK exposes them through the beta resource `client.beta().organization().spend_limits().increase_requests()`. Two methods read them:

- `list(IncreaseRequestListParams)` calls `GET /v1/organizations/spend_limit_increase_requests` and returns `Page<BetaSpendLimitIncreaseRequest>` when awaited.
- `retrieve(IncreaseRequestRetrieveParams)` calls `GET /v1/organizations/spend_limit_increase_requests/{spend_limit_increase_request_id}` and returns one `BetaSpendLimitIncreaseRequest`.

The Rust chain and the URL are shaped differently. The SDK nests `increase_requests()` under `spend_limits()`, while the HTTP path uses its own segment, `spend_limit_increase_requests`, directly below `/v1/organizations/`.